**Is it true that Anthropic's corp dev people screen several acquisition targets a day using Claude?**

Yes, by Alice Fong's account. Her May 2026 article on Anthropic's finance team says corporate development and IR (investor relations) use Claude Cowork to produce screening reports for three to four acquisition targets a day. The reports are built from notes and public data, then rolled up into memos in minutes. Fong describes the effect on the team this way: "The team spends their time on judgment and making the call, not on the first draft."